**I validate paths on memory writes. Can reads and renames skip the check?**

No. An implementation of Claude's memory tool must validate every path in every command: `view`, `create`, `str_replace`, `insert`, `delete` and `rename`, where both `old_path` and `new_path` need checking. The threat is directory traversal, in which a path climbs out of its intended folder. Take this request:

```json
{
  "command": "delete",
  "path": "/memories/../../secrets.env"
}
```

The string begins with `/memories`, yet the two `..` segments lead to a file outside the `/memories` directory. Your application runs each file operation that Claude requests, so an unchecked malicious path like this one can reach files that were never part of memory, whichever command carries it.